**List Message Batches with curl on the Claude API**

List Message Batches can be called from a shell with curl against `https://api.anthropic.com/v1/messages/batches`. The command sends two headers. `anthropic-version` is set to `2026-10-21`, and `Authorization` carries the API key from the `ANTHROPIC_API_KEY` environment variable as a Bearer token. The Claude API responds with the Workspace's Message Batches, most recently created first.

```bash
curl https://api.anthropic.com/v1/messages/batches \
    -H 'anthropic-version: 2026-10-21' \
    -H "Authorization: Bearer $ANTHROPIC_API_KEY"
```